**How to use your own Context7 plan in Claude Code**

The Context7 plugin, maintained by Upstash, links Claude Code to a hosted remote MCP (Model Context Protocol) server at `https://mcp.context7.com/mcp`, which supplies library documentation. Nothing has to run locally for that connection: Node.js, npm and npx are not required. An API key is also optional. With no key, the plugin connects anonymously and shares the anonymous rate limits. The steps below are for someone who wants to use their own Context7 plan instead.

1. Create an API key in the Context7 dashboard at context7.com/dashboard.

2. Export the key as an environment variable named `CONTEXT7_API_KEY`. This has to happen before Claude Code is launched. A shell startup file such as `~/.zshrc` or `~/.bashrc` is one place for the line:

```bash
# e.g. in ~/.zshrc or ~/.bashrc
export CONTEXT7_API_KEY="your-api-key"
```

Replace `your-api-key` with the key from step 1.

3. Leave the plugin's configuration as it is. Its MCP server configuration picks up `CONTEXT7_API_KEY` automatically.

4. Restart Claude Code after setting the variable.

5. Return to the Context7 dashboard and verify usage there.

Skipping all five steps still leaves a working plugin. The difference is which limits apply: an anonymous connection shares the anonymous rate limits, while a connection made with the key uses the plan of the person who created it.